**Q: I'm a geophysicist. Isn't Claude Science really just for biologists?**

No. Claude Science, the beta research toolset in Claude, comes with plugins of different scope. The plugin named **Claude Science** can be used in any field of research, so it fits geophysics as well as biology.

The ones aimed at particular disciplines are the **Claude Science: Life sciences** plugins. Those cover multidisciplinary fields in biology, chemistry and clinical research. For your work, the general **Claude Science** plugin is the one to use. You'll need a Pro, Max, Ultra, Team or Enterprise plan.